**Picking a model for one session, or adjusting its effort**

In Claude Code's model picker, pressing s uses the highlighted model for this session alone, and the Left and Right keys step the effort level down and up. To move these functions to other keys, name the actions in a block whose context is `ModelPicker`: `modelPicker:thisSessionOnly` for the session-only choice, and `modelPicker:decreaseEffort` or `modelPicker:increaseEffort` for effort. This example in `~/.claude/keybindings.json` assigns the session-only choice to `o`:

```json
{
  "bindings": [
    { "context": "ModelPicker", "bindings": { "o": "modelPicker:thisSessionOnly" } }
  ]
}
```